Election night will bring a flood of readers to a local-news explainer bot, and the editor's developer wants more headroom from Claude. In the morning she sent a request covering one model; by lunch she realizes she left out a second.

On Claude Platform on AWS, a user signed in with the Admin role asks for higher limits or a higher tier through **Request higher limits**, the button at the top right of `platform.claude.com/spending/rate-limits`. Anthropic support reviews the request and replies to the contact email address given. An organization can send only one request every 24 hours, so her follow-up through the form has to wait, though she can also contact her account representative or Anthropic support.

Organizations with HIPAA readiness enabled, a Zero Data Retention (ZDR) arrangement, or customer-managed encryption keys (CMEK) turned on can't use this form.